Who continues a Claude turn that ended in a pause rather than a finished answer? In the TypeScript SDK's beta tool runner, the runner does, provided the project uses `@anthropic-ai/sdk` 0.121.0 or a later release. A streaming loop that inspects each turn after `finalMessage()` should therefore not break out on a pause, even when the turn carries a tool call. The `stop_reason` that marks this state is `pause_turn`.